Mei is a bootcamp student building a greenhouse monitor in TypeScript. She calls a weather tool and only wants the temperature out of the reply, but the compiler refuses to let her read the field.

Her client uses the Model Context Protocol (MCP). Under proposal SEP-2106 (Final, created 2026-01-06), a tool result's `structuredContent` has the type `unknown`, because it may hold an object, an array or a primitive. She has to narrow it before reading a property:

```typescript
const sc = result.structuredContent;
if (sc && typeof sc === "object" && !Array.isArray(sc)) {
  const temp = (sc as Record<string, unknown>).temperature;
}
```

Here `result` is what `client.callTool` returned. The first test skips a missing or `null` value, `typeof` excludes strings, numbers and booleans, and `Array.isArray` excludes lists. Only then does the cast to `Record<string, unknown>` make `temperature` accessible.